**Timeline of a remote session: from login to a subtitled clip in the QuickDesign CLI**

A user is connected to a server over SSH and wants a captioned video from the QuickDesign CLI (`@quickdesign/cli`).

**First, the login starts.** `quickdesign login` is designed to open the default browser and wait for the QuickDesign web app to return a token.

**Next, the handshake fails to arrive.** Remote SSH is one of the environments that can be unable to deliver the token over the loopback handshake, along with corporate VPNs, containers and browsers that block HTTPS→localhost. The browser tab displays the access token in a copy box, so the user pastes it into the terminal where `login` is waiting and presses Enter. The paste finishes first, and the handshake is cancelled cleanly.

**Then the credentials are stored.** The CLI keeps them in `~/.config/quickdesign/auth.json` with 0600 permissions. This file is where the access and refresh tokens live, and the refresh token lets later commands renew an expired session without another prompt.

**The video is generated.** `--provider` accepts `sora2`, `kling`, `seedance` or `ugc`. One or more `--reference-image` flags turn on Seedance 2.0 reference-to-video (r2v); choosing `ugc` would instead require both `--image` and `--audio`.

```bash
quickdesign video generate --provider seedance \
  --reference-image https://cdn.example.com/bracelet.jpg \
  --reference-image https://cdn.example.com/model.jpg \
  --prompt "@Image2 wearing @Image1, slow catwalk" \
  --aspect-ratio 9:16 --duration 5 --wait -o ./catwalk.mp4
```

**Last, subtitles are burned in.** `quickdesign video subtitle <video>` auto-uploads a local file to R2 and adds karaoke-style captions with ElevenLabs ASR (speech recognition) and libass, at roughly $0.03 per minute by the README's figure. The default look is bottom-positioned Montserrat 65px bold, 5 words per line, highlighted in yellow. The other `--style` values are `tiktok`, `minimal`, `karaoke` and `reels-pop`.